**How an interactive Claude Code session reports unmatched file-path rules**

In an interactive session on v2.1.305 or later, Claude Code sends the full warning about a `Write`, `NotebookEdit`, `MultiEdit`, or `Glob` path rule to the debug log. Whether anything shows below the startup banner depends on the rule's type. Allow rules produce no row there. Deny and ask rules do, and the row suggests a replacement, as in `⚠ Deny rule Write(docs/**) never matches · use Edit(docs/**)`.